Listing, adding and removing a service account's workspace memberships is possible from either direction in the Anthropic Python SDK, and `ServiceAccountWorkspaceMember` is the type used on both. Fetching or updating one membership is possible from only one direction, because the service account side, `client.organization.service_accounts.workspaces`, stops at `list`, `add` and `remove`. For `retrieve` and `update`, the resource to use is the workspace side, `client.organization.workspaces.service_accounts`.

```python
# client is the SDK client; params holds keyword parameters
client.organization.workspaces.service_accounts.update(
    service_account_id, workspace_id=workspace_id, **params
)
```